A developer at an e-commerce shop followed Anthropic's async tool loop tutorial, in which a program calls the Claude Messages API directly and runs a slow tool in the background. Now she swaps the stand-in for her real storefront tests, whose failure messages contain chunks of HTML full of `<` and `>` characters. She plans to pass the output straight to Claude.

One step comes first. Real tool output such as test results is untrusted, so its angle brackets should be escaped before it is returned as a tool result. The Python stand-in returns a fixed summary and marks the spot with a comment:

```python
# Real output is untrusted: escape its angle brackets.
return f"{package}: 227 passed, 1 failed (test_login)"
```

In her version, the function escapes the real test output at that point. The escaped string becomes the `content` of the final `tool_result` block.